Developer API keys for Claude are secrets sent with each request, and they belong in a secrets manager. They should not appear in source control, in client-side code or in prompts. Rotate them on a schedule. If you think one has leaked, disable or delete it on the API keys page of the Claude Console (`platform.claude.com/keys/api-keys`).